Beatriz manages projects at a design agency. One of her channels includes a freelance illustrator as a guest, and another is shared with a client company. She wants Claude's help in both but is unsure whether it will respond, or whether outsiders could use it to look around the agency's workspace.

The first question goes to her admin. Whether Claude Tag answers in a channel with guests, or in one shared with another company, is an admin setting. The second has a fixed answer: where Claude does answer in such a channel, it keeps to that channel and does not search the rest of the workspace from there. Beatriz asks the admin how the setting stands, and she plans on Claude not finding material from other agency channels while working in these two.